**`fallback` blocks in history need the beta**

A `fallback` block is content that server-side fallback, the Claude API beta for retrying refusals on another model, places in a response. When that block is part of the history you send back, the request is valid only with a `server-side-fallback` beta such as `server-side-fallback-2026-07-01`. The requirement covers every request of the conversation, not only the turn where the fallback took place. A request that drops the beta gets a 400 `invalid_request_error` that rejects the block.